An internal-tools developer at a manufacturing company built a small dashboard for uploading Plugin updates. Its failure message shows only the HTTP status, so a 400 tells her colleagues almost nothing about the cause.

Create Plugin Version in the Claude Plugins API (`POST /v1/organizations/plugins/{plugin_id}/versions`, Claude Enterprise organizations only) supplies a more specific value at `error.details.error_code` in the response body. Its codes are:

- `cmek_key_disabled` (HTTP 400)
- `cmek_key_network_blocked` (HTTP 400)
- `unsupported_charset` (HTTP 400)
- `sandbox_egress_restricted` (HTTP 403)
- `skill_name_taken` (HTTP 409)
- `registration_pending` (HTTP 503)

Three codes share status 400, so the status alone cannot tell them apart. She displays the code beside the status. She also keeps a fallback message, because the endpoint can return the Claude API's general HTTP errors too.